A desktop app developer adds Model Context Protocol (MCP) support for field technicians whose laptops drop off the network often. Much of her code has nothing to do with tools: it keeps a link alive, notices drops, dials again and works out what the server still remembers.

SEP-2575, "Make MCP Stateless" (created 2025-06-18), identifies this as the client-side cost of stateful MCP. Client developers must write complex code to manage a persistent connection, handle the inevitable network failures and reconnections, and resynchronize state after a disconnect. The SEP counted this among its motivations for making MCP stateless by default, with long-lived connections reserved for cases that truly need them. To learn which of her routines are still necessary, she should check the current MCP specification and changelog, as the Final SEP is a historical record.